**Q: Zero Slack-mention Claude Tag sessions in my Compliance API export. The query sets `user_ids[]`. Related?**

Yes, that parameter is the cause. On `GET /v1/compliance/apps/sessions/remote` (Claude Enterprise organizations only), `user_ids[]` takes 1–10 IDs obtained from the List organization users endpoint and matches the session's owning user. An agent-owned session, such as a Claude Tag session started by a Slack mention, has no owning user: `user` is `null` and `agent_id` is set. Every agent-owned session is therefore excluded whenever the filter is present.

Remove `user_ids[]` to get them. You can still narrow the results with `organization_ids[]` or a `created_at` range, then pick out agent-owned sessions in your own code by their non-null `agent_id`.